A platform team runs an internal proxy that tidies every product team's Claude API requests before forwarding them. Some rewritten requests come back with a 400 error, and an engineer proposes swallowing it and returning a generic "try again" message.

That error should reach the caller. On Claude models with preserved thinking, a prefix check guards the conversation: changing the system prompt, tools, or an earlier message can make later thinking invalid, and the request can then get a 400 error.

When other people's requests pass through a library, proxy, or gateway, its rewrites alter their conversation history. Those callers might have no way to see the alteration, and they might be unable to fix it. A generic message would leave the product teams guessing at a change made outside their code. The proxy should therefore not hide the prefix check's 400 error.